**Telling completed file deletions from failed ones**

Claude's Compliance API activity feed uses separate types for the two outcomes of removing a file from a Claude project. When the file was actually deleted, the record always holds the file's ID in `claude_file_id` and the project's ID in `claude_project_id`, and it is a `ClaudeProjectFileDeleted` object of type `claude_project_file_deleted`. When the delete request did not succeed, the feed shows a `ClaudeProjectFileDeletionFailed` object instead, with the type `claude_project_file_deletion_failed`.

```
GET /v1/compliance/activities?activity_types[]=claude_project_file_deleted&activity_types[]=claude_project_file_deletion_failed
```